**Design note: one framework for many kinds of AI work, meant to last**

The AI Fluency Framework, taught in the Claude Academy course "AI Fluency: Framework and Foundations," is general in two ways. It spans different ways of interacting with AI, and it is built to stay useful while AI changes.

**Breadth across modes of interaction.** The framework names three major ways of interacting with AI: Automation, Augmentation, and Agency. Its four core competencies, the 4Ds (Delegation, Description, Discernment, and Diligence), apply across all three. A person who moves from one mode to another therefore carries the same four competencies along.

**Durability over time.** The framework is designed to remain relevant as AI systems continue to evolve. The course presents the 4Ds as a lasting guide for working with these systems as AI technologies develop.

**The view of collaboration behind it.** According to the course, the most powerful outcomes emerge when humans and AI build on each other's strengths. In keeping with that view, it recommends treating AI as a thinking partner rather than just a tool.

**The commitments that come with the partnership.** The recommendation to work with AI as a thinking partner is paired with four commitments that the person maintains: effectiveness, efficiency, ethics, and safety. The course describes someone who combines the partner approach with those four commitments as well positioned to navigate the future of human-AI collaboration.